Is there a separate migration call? The developer of a bike-share help bot asks this while scripting a change for a Claude workspace on Legacy Zero Data Retention (ZDR). The goal is to have it use the company's activated Google Cloud Storage bucket.

The attach itself does the move. With customer-owned storage in Enterprise Frontier Safeguards (EFS, in beta), attaching the bucket through the Admin API moves a Legacy ZDR workspace to EFS. The request is `POST /v1/organizations/workspaces/{workspace_id}` with `inference_data_privacy.safeguards_storage` set to type `external` and `human_review` set to type `disabled`.

The request can fail with a `message` saying that the workspace can't move to your own storage. In that case, create a new workspace with the bucket already attached. On Claude Models on Google Cloud (Anthropic managed), a Legacy ZDR organization should talk to its Anthropic account team before attaching.